An auditable authorization trail for all server access is something an organization may need in order to meet compliance requirements when it uses the Model Context Protocol (MCP). Another organization may simply want employees to open MCP tools with the corporate single sign-on (SSO) credentials they already have, skipping per-service authorization flows. Either reason is grounds for adopting the MCP extension called Enterprise-Managed Authorization.